Rafaela maintains a Node.js backend for a ticketing company. While browsing the GitHub repository anthropics/anthropic-sdk-typescript, she spots a helper module that would save her an afternoon, and she wonders whether she can import it and count on it surviving her next dependency upgrade.

The module sits under `src/internal`, so she cannot count on that. The README in that directory of the Anthropic SDK for TypeScript (npm package `@anthropic-ai/sdk`) says: "The modules in this directory are not part of this package's public API and will change between releases." Code that depends on one of those modules could therefore break when she upgrades.

She leaves `src/internal` alone and imports from the package itself, as the SDK's getting-started example does:

```js
import Anthropic from '@anthropic-ai/sdk';

const client = new Anthropic({
  apiKey: process.env['ANTHROPIC_API_KEY'], // This is the default and can be omitted
});
```